Ben runs agent-driven test jobs in a sandbox and wants them to be repeatable. A command that contacts a host outside his approved list should be turned away the same way on every run. He also wants to suggest how large the agent's dynamic workflows should be.

Version 0.3.219 of the Claude Agent SDK for TypeScript added a setting for each need to the SDK settings types:

- `sandbox.network.strictAllowlist` deterministically denies non-allowlisted hosts in sandboxed commands.
- `workflowSizeGuideline` sets the advisory dynamic-workflow size guideline.

Ben sets `sandbox.network.strictAllowlist` for the network rule, which applies to sandboxed commands. He sets `workflowSizeGuideline` for workflow size, keeping in mind that it is advisory and should not be treated as a hard limit.